Tuning an existing parameter and getting better results is routine optimization, and it signals a possible obviousness problem that warrants further investigation. Three other patterns send the same signal: a predictable combination of known elements, an aesthetic, ergonomic or stylistic change with no functional advantage, and a solution that was "obvious to try" because it was one of a few identified options with a reasonable expectation of success. Anthropic's invention-intake skill, part of the ip-legal plugin in the claude-for-legal repository, marks all four as obviousness red flags.